**Q: Checking my understanding before I set up a Zoom Linux bot: I create an app on the Zoom Marketplace, make a JWT from its credentials, and need an extra token for external meetings. Correct?**

That is correct. The Zoom plugin's `meeting-sdk/linux` skill says a Zoom Meeting SDK Linux bot needs a Zoom Meeting SDK App, created at the Zoom Marketplace (marketplace.zoom.us), which supplies a Client ID and Secret. The JWT token is generated from that Client ID and Secret. External meetings additionally require either an OBF token or a ZAK token, obtained via the REST API. The skill lists a fourth credential for raw recording: a Meeting Recording Token, which it marks as optional and which comes from the API operation `meetingLocalRecordingJoinToken`.